# Spending controls under Linked billing: who holds each dial

With Linked billing (beta, part of Claude Platform OAuth), an app operator sends Claude API requests that a linked customer's Claude organization pays for. Four spending controls surround such a request, and they don't all act on it.

| Control | Belongs to | Acts on a customer-paid request? |
| --- | --- | --- |
| Spend cap for the app | Customer | Yes |
| Organization's monthly spend limit | Customer | Yes |
| Spend limits set on the organization and its workspaces | Operator | No |
| Monthly spend cap of the usage tier | Operator | Yes |

The last two rows are easy to confuse. Limits that the operator configures for itself don't hold back usage that customers fund. The tier's cap works differently, because the request is executed in the operator's organization and remains under the operator's usage tier, along with its rate limits, model access, service tier, data retention, and encryption keys. When the operator hits that cap, the Claude API turns away all of the organization's traffic with `enforced_spend_limit_reached`, even requests that a customer would have paid for. Customer-paid usage never adds to the total measured against the cap.

Staying under the limits isn't sufficient, since the billed organization also needs a way to pay. That organization is the customer's when your app charges a customer, and your own when someone else's app charges you. Credit purchased in the Claude Console for that organization qualifies, and an organization on invoiced billing receives an invoice instead. Some promotional credits from Anthropic don't qualify.